**How big should a Claude Code pilot be, and who goes in it?**

Aim for 20-50 developers, chosen from people who are already comfortable with AI-assisted tools. That figure comes from Anthropic's guide "Scaling agentic coding across your organization," which makes this pilot group the first step of a rollout. The guide also says how to regard them: "These aren't just your early adopters—they're your future agentic coding champions." The distinction matters because the same developers take on later roles in the plan, mentoring colleagues at the kick-off hackathon and then serving as internal consultants as adoption of Claude Code grows across the organization.